**Stray 401 a few minutes after refreshing a customer token**

*Our sandboxed agent uses the Anthropic TypeScript SDK with a Linked billing credentials file. Shortly after our back end refreshes the token, a single call fails with 401, then everything works. I thought the old token would last until it expired.*

It doesn't. Within a few minutes of a refresh, a request carrying the earlier access token gets a `401`. A client can respond by reading the credentials file again and resending with the new token.

The TypeScript and C# SDKs, used on their own, let that one request fail instead. Send it once more yourself, and the next request uses the new token from the file. This is behavior of Linked billing, where each customer has their own OAuth token, in the Claude Platform OAuth beta.